**Tracing agent activity back to the prompt that caused it**

A single prompt to a Claude Agent SDK agent can set off multiple API requests along with tool calls. With OpenTelemetry export turned on, each of those actions emits an event, and the events can flow into an observability stack that a team already runs, such as Langfuse, Honeycomb, Datadog or Grafana. The tag that links each event to its originating prompt is `prompt.id`.